A number theorist has been stuck on one conjecture for two years and wants many independent attempts at it, with someone keeping track of what each attempt actually showed. The math-proof plugin for Claude Code offers this through `/math-proof:siege`. At the start of every round, a fresh sub-agent called the judge receives a plan brief, which tells it: "You are directing a structured multi-round attempt at a hard mathematics problem."

The loop works as follows. The judge composes queries, and each one is sent independently to what the brief calls "a deep reasoning engine with a very large thinking budget." The results come back as files. The judge folds what those files established into a running summary, and only then composes the next round. She starts it by giving the command her problem stated in full, or the path of a file holding it.